A junior developer at a fitness studio is told that the live classes embedded in the studio's site are broken. She has many guesses and no idea which to test first.

The Zoom plugin for Claude supplies an order in its Meeting SDK Web 5-Minute Preflight Runbook, which is meant for use before deep debugging of a Zoom Meeting SDK Web integration. Its numbered steps run as follows:

1. Confirm the integration surface.
2. Confirm required credentials.
3. Confirm lifecycle order.
4. Confirm event/state handling.
5. Confirm cleanup and upgrade posture.
6. Run quick probes.
7. Apply the fast decision tree.
8. Consult the source checkpoints.

The first five steps confirm how the integration is set up. The probes test whether it behaves, the decision tree maps symptoms to likely causes, and the checkpoints list official docs and raw docs in the repo.